**Q: I dumped the environment in my `checkout` hook and found `GIT_CONFIG_KEY_n` variables I never set. Where do they come from, and do they affect Claude's own git commands?**

The Claude Code self-hosted runner sets them, on v2.1.280 or later. Before the `checkout` or `post-session` hook runs, it puts git settings into the hook's environment as `GIT_CONFIG_COUNT`/`GIT_CONFIG_KEY_n`/`GIT_CONFIG_VALUE_n` pairs and git environment variables. The reason is that these hooks hold the session's access token while their git reads files sessions can write, such as `~/.gitconfig` and a checkout's `.git/config`.

Git ranks the injected settings above every configuration file. They apply only to git run by your hooks, and the session's own git is unaffected. Self-hosted environments are in public beta on Team and Enterprise plans.